Somewhere between 30 and 50 available tools lies the range beyond which Claude's tool selection starts to degrade. A Claude API agent with 200 tools loaded at once is well past that range. Cutting tools from the library is not the only remedy: Claude 4.5 and later models can pull in a focused set of relevant definitions on demand, so accuracy holds up across thousands of tools. The Claude Platform feature that does this is the tool search tool.